**Q: Reading through my Agent Skill's test runs, I noticed that the agent wrote nearly the same chart-building script from scratch every single time. Should I do anything about that?**

Yes, bundle it. When every test run independently writes a similar helper script, such as a chart builder or a data parser, that repetition is a signal that the script belongs in the skill itself. Put it in the Agent Skill's `scripts/` directory. Bundling repeated work is also one of the guidelines to include when you give eval results and the current `SKILL.md` to an LLM and ask it to propose improvements.